**Questions and answers on artifacts, memory and Claude Tag in Claude Code 2.1.284**

Claude Code is Anthropic's agentic coding tool. These answers describe behavior introduced in its 2.1.284 changelog.

**Why was my file refused when I published an artifact?**

Check whether it sits on a network share. From 2.1.284, artifact publishing turns away files at a `\\host\share` path or on a `/net` automount.

**Can a file on the network be published at all?**

Yes, when it is on a mapped network drive that was added with `--add-dir`.

**What happens to hidden or imitation markup in memory files?**

Auto-memory loading neutralizes two things before the text reaches Claude: invisible characters, and tags that imitate Claude Code's own markup. This covers both `MEMORY.md` and recalled memory notes.

**Why does Claude keep sending me a sign-in notice in Claude Tag?**

Claude Tag is where members reach Claude by @mention in Slack. A person who hasn't connected their Claude account gets Claude's private sign-in notice at each @mention. Before this change, Claude went quiet after the first notice.

**What does "Opus (latest)" mean in Claude Tag?**

It is one of the model family choices added in this release. A family choice tracks the newest model in that family instead of naming one version.

**Where can a model family be chosen?**

It can be set for a thread, as a channel default, or for your DM.